# Decision guide: does Claude need a connector, a skill, or a plugin?

Claude offers three customizations in claude.ai and the Claude desktop app. Start from what is missing.

**Claude can't reach your data or tool.** Add an MCP connector, which gives Claude access to a tool or data source.

**Claude does the work, but not your way.** Add a skill, which teaches Claude how you or your team handles a task. A skill fits whenever you want Claude to follow your process: your release-note format, your contract checklist, or your weekly report.

**You need just one of those.** No plugin is required. A skill can be added by itself, and so can a connector.

**You need several pieces, installed and shared together.** Choose a plugin, which packages skills, MCP connectors, commands, and agents into one unit that is installed once and can be passed to others. Typical cases are everything for one tool, or a team's standard setup.

**You use a product that already has a plugin.** That plugin bundles the product's connector with the skills that use it, so one install brings both. One step remains after you add it: sign in to the connector from the plugin's page.

**You are deciding for a whole organization.** On a Team or Enterprise plan, an Owner has three controls over plugins. The Owner chooses which ones members can add, installs some for everyone, and adds the organization's own.

| Need | Choice |
|---|---|
| Access to a service | MCP connector |
| A task done a particular way | Skill |
| Several parts as one install | Plugin |